Blast Radius, a Claude Code mod that holds risky shell commands, demonstrates three patterns for mod authors. The first is holding a `tool.call` until the user answers and returning `{ deny }` with a reason that Claude can act on. The second is drawing one report in either of two places: a `Pane`, or the `AbovePrompt` band when the terminal is too narrow for a pane. The third is measuring with `$.process.run` and passing paths as arguments, so that nothing in them runs as shell.